**Q: We're planning an upgrade of the Anthropic PHP SDK from 0.5.0. Which release brought Claude Opus 4.6 and automatic caching, and what else came along with it?**

Both came in version 0.6.0 of the Anthropic PHP SDK (anthropic-sdk-php), released on 2026-02-19. On the model side, it added Claude Opus 4.6 and `claude-sonnet-4-6`. On the API side, it added adaptive thinking, speed mode and top-level cache control, which is the feature also called automatic caching.

Two smaller changes shipped in 0.6.0 as well. The SDK began to warn when thinking is enabled for certain models, and it started using a getenv helper that is aware of PHP's `$_ENV`.